A restaurant's reservation assistant, built on `claude-opus-5-6`, can check table availability through a tool and must also hand the website a confirmation record. The response handler always treats the first block as the record, and it throws an error on the turns where Claude asks for the availability check.

The request combines the two structured outputs features. JSON outputs (`output_config.format`) set the format of Claude's response, and strict tool use (`strict: true`) validates tool names and inputs against the schema. Using them together in one request is supported, as is using either alone.

With both present, the order is not fixed. Claude might call the tool first, which produces a `tool_use` block, or it might respond with the JSON, which arrives as a `text` block. The handler should check each block's type, running the tool for `tool_use` and parsing the confirmation from `text`.